`--audiences` and `--include-email` are the two flags to pass when using the gcloud CLI to obtain a Google identity token for Claude API Workload Identity Federation (WIF). The first sets the audience to `https://api.anthropic.com`, and the second asks for the service account's email in the token:

```bash
gcloud auth print-identity-token \
  --audiences="https://api.anthropic.com" \
  --include-email
```

This command is the CLI alternative to sending a GET request to the Google Cloud metadata server.